**Session behavior right after an unpause**

An agent's own sessions on a self-hosted Claude Managed Agents server wait after the unpause. Each one needs a message or the answer to an open call, unless one of that session's workflow runs ends. Coordinator sessions differ. A coordinator is an agent that lists this agent as a subagent, and its session can run the agent's work at once.